Each time a bridge-design agent launches a load simulation, about 12 minutes pass before its next request. The developer changed one setting to keep the prompt around for an hour and assumed that it applied to the whole request.

It applies in one place only. On the Claude API, an explicit `cache_control` marker and the top-level `cache_control` field for automatic caching (where available) each default to a 5-minute TTL. An agent loop that uses both and wants the 1-hour TTL sets `ttl: "1h"` twice:

```json
{
  "cache_control": {"type": "ephemeral", "ttl": "1h"},
  "system": [
    {"type": "text", "text": "<engineering standards>", "cache_control": {"type": "ephemeral", "ttl": "1h"}}
  ]
}
```

Leaving the marker at its default puts a 1-hour entry after a 5-minute one, which violates the rule that longer TTLs come first. On Claude Fable 5.2 and Claude Fable 5.1, a `max_tokens: 0` keep-alive on the 5-minute TTL is usually cheaper than the 1-hour TTL.